**How do I remove a memory store on Amazon Bedrock? Which HTTP call is it?**

Send an HTTP `DELETE` request to the path `/anthropic/v1/memory_stores/{memory_store_id}`. That is the Claude API's "Delete a Memory Store" endpoint on Amazon Bedrock, and it is in beta. Replace `{memory_store_id}` with the ID of the store you want gone, so the request line has this shape:

```
DELETE /anthropic/v1/memory_stores/{memory_store_id}
```

Check the ID before you send the request, because deleting a memory store can't be undone. When the call succeeds, the endpoint answers with a confirmation object whose `type` is `"memory_store_deleted"`.